**How `effort` influences thinking**

The `effort` parameter of the Claude API sets how many tokens Claude spends on a response, and thinking responds to it on models that support the parameter. Raising the level makes Claude quicker to start thinking and makes that thinking longer. Lowering it allows Claude to omit thinking altogether when a problem is simple. Thinking is not a prerequisite for the parameter: effort applies to every output token, so it functions whether thinking is active or not.